**Timeline of a state-carrying deployment workflow**

In Anthropic's claude-plugins-official repository, the plugin-dev plugin's command-development skill includes a reference, advanced-workflows.md, that shows how Claude Code slash commands can keep state between invocations. One command writes a file and later commands read it. The example is a deployment.

**First invocation: initialization.** The "Initialize deployment workflow" command has `allowed-tools: Write, Bash(git:*)`. It reads the branch and latest commit through inline Bash, written as an exclamation mark before a backticked command:

```markdown
Current branch: !`git branch --show-current`
Latest commit: !`git log -1 --format=%H`
```

It saves state to `.claude/deployment-state.local.md`, whose YAML frontmatter has five fields:

```markdown
---
initialized: true
branch: $(git branch --show-current)
commit: $(git log -1 --format=%H)
timestamp: $(date -u +%Y-%m-%dT%H:%M:%SZ)
status: initialized
---
```

It ends by telling the user to run `/deploy-test`.

**Second invocation: `/deploy-test`.** This command reads the state file, runs the tests, updates the state to 'tested', and points to the next command:

```markdown
---
description: Run deployment tests
allowed-tools: Read, Bash(npm:*)
---

Reading deployment state from `.claude/deployment-state.local.md`...

Running tests: !`npm test`

Updating state to 'tested'...

Tests complete. Run `/deploy-build` to continue.
```

**Third invocation: `/deploy-build`.** This is the build step named in the state file's list of next steps.

**Fourth invocation: `/deploy-execute`.** The deploy step comes last, so the full order after initialization is `/deploy-test`, `/deploy-build`, `/deploy-execute`.

The reference credits this state-carrying pattern with four benefits: state persists across commands, the workflow's progression is clear, there are safety checkpoints, and the workflow can be resumed.